Amina coordinates teaching for a university business department. A colleague suggested that she copy whatever method the computer science faculty used to teach the AI Fluency Framework, but her students, timetable and aims are different.

Claude Academy's course on teaching AI Fluency names three things that an educator's choice of approach should match: the students' readiness, the available time and the learning goals. Amina can test each of the four approaches (linear, non-linear, focused and two-loops) against them. On readiness, beginners who need structure do best with the linear approach. More experienced students benefit from non-linear or loop-based teaching, which reflects real-world complexity, or from a focused deep dive into one competency, which gives greater depth. She then weighs how many class hours she has and what her students are meant to learn before settling on one.